`XERO`, `QUICKBOOKS` and `NETSUITE` are the values that identify supported ERP systems in the TRES API's `integratedApp` field. They stand for Xero, QuickBooks Online and NetSuite respectively. An unfamiliar value can be checked by calling `introspect("IntegrationsQueryNode")`, which confirms the enum. These values are the ones used by tres-invoice-bill-matching, the skill in the TRES Finance plugin for Claude Code that closes ERP invoices and bills against blockchain transactions.